**Check the platform before depending on live searches**

Teams that reach Claude through a cloud platform, and want it to look up facts on the web during a request, have an availability question to settle first. Support varies from one platform to another, and some don't provide the capability. An application designed on the assumption that Claude can search everywhere may therefore not carry over. The feature affected by this limit is the web search tool, which appears in a request's `tools` list under the name `web_search`.